Someone who already has a layout in InDesign, an image file from Photoshop, a PowerPoint presentation or a PDF may want an AI agent to work on it without losing the ability to edit it. "Bring in what you have" is how one Claude marketplace listing puts this, adding that all four file types remain editable. The plugin making that claim is CoDesign.